A physical therapist at a software company has an idea for a patient feature, but her slide deck leaves the product team guessing at how it would work. She does not write code and asks whether there is another way to show it.

Seth Hain, SVP of R&D at Epic, described a close parallel in a Q&A with Anthropic about non-developers using tools like Claude Code. A friend of his, a pharmacist at Epic, came back with a full prototype of new functionality he wanted in MyChart, Epic's patient software. With AI, Hain said, the pharmacist could show everyone what he wanted in an interactive way, going beyond slides or written documentation. The prototype became a quick link that colleagues were exploring and iterating on together.